The "Next" button in an agricultural cooperative's staff browser fails every time. The first screen of members and their saved Claude instructions loads correctly, but the second request comes back as 400 Bad Request. The button sends only the continuation token and drops the filter.

That browser uses the Compliance API's user preferences endpoint, which is in beta and limited to Claude Enterprise organizations. It paginates with `limit` (default 20, maximum 100) and `page`. The `next_page` token from one response goes back unchanged as `page`. Every page request must also carry the same `include_unset` and `user_ids[]` values as the others, or the call returns 400. Here the first call set `include_unset=true`, which lists every current member, so the follow-up repeats it:

```bash
curl --fail-with-body -sS -G \
  "https://api.anthropic.com/v1/compliance/organizations/91012d09-e48b-438e-a489-1bebfd8fa6f9/user_preferences" \
  -H "x-api-key: $ANTHROPIC_COMPLIANCE_ACCESS_KEY" \
  -H "anthropic-version: 2026-10-21" \
  --data-urlencode "include_unset=true" \
  --data-urlencode "limit=100" \
  --data-urlencode "page=$NEXT_PAGE"
```